**Default context windows for matched pinned models in Claude Code**

Whether a Claude Code session gets 200K or 1M tokens of context from a pinned model depends on the model that the pinned ID is matched to. Pin Opus 4.8 or Sonnet 5, which have native 1M windows, and the default is 1M. Pin some other recognized model and the default drops to 200K. A team that pins Opus 4.6 or Sonnet 4.6 and wants the larger window adds `[1m]` to the end of the ID, so the Opus line becomes `export ANTHROPIC_DEFAULT_OPUS_MODEL='claude-opus-4-6[1m]'`.